**Surely the input and output token headers survive on Claude in Microsoft Foundry, even if the combined ones don't?**

They do not. Foundry responses leave out all nine of Anthropic's standard rate limit headers:

- Combined: `anthropic-ratelimit-tokens-limit`, `anthropic-ratelimit-tokens-remaining`, `anthropic-ratelimit-tokens-reset`
- Input: `anthropic-ratelimit-input-tokens-limit`, `anthropic-ratelimit-input-tokens-remaining`, `anthropic-ratelimit-input-tokens-reset`
- Output: `anthropic-ratelimit-output-tokens-limit`, `anthropic-ratelimit-output-tokens-remaining`, `anthropic-ratelimit-output-tokens-reset`

Any logic that paces requests from these values has nothing to read when it calls Claude through Foundry, whichever group it depends on. Manage rate limiting with Azure's monitoring tools instead. Azure Monitor, for instance, tracks API usage, latency, and error rates for your Claude traffic.